**Q: Does the expansion kickoff command in the employment-legal plugin fail if I leave off the country?**

No, it doesn't fail. When `expansion-kickoff`, a skill in the employment-legal plugin of Anthropic's claude-for-legal repository, is run without an argument, it asks which country you mean. The argument it expects is a country name. To start planning an expansion into Germany, for instance, you would type:

```
/employment-legal:expansion-kickoff Germany
```

The bare form also works, and the skill will then prompt you for the country:

```
/employment-legal:expansion-kickoff
```